Since iMessage records no structured mentions, the iMessage channel plugin for Claude Code needs regexes to decide when a group message addresses the assistant. Matching ignores case, and typical patterns are `^claude\\b` and `@assistant`, as written in JSON. Any group with `requireMention` turned on depends on these patterns, so they must be set for such groups. They are stored in `~/.claude/channels/imessage/access.json` as the array `mentionPatterns`.

```jsonc
// Case-insensitive regexes that count as a mention.
"mentionPatterns": ["^claude\\b", "@assistant"],
```